Thirty days of data retention is mandatory for the Covered Models Claude Fable 5.1 and Claude Fable 5.2. An organization set to zero data retention (ZDR) does not meet that requirement, although Anthropic can expressly authorize ZDR on Claude Fable 5.1. Without such authorization the call is rejected, just as it is on Claude Fable 5.2 and Claude Fable 5, and the Claude API error reads `400 invalid_request_error`.